**Q: Can I run Claude Code's ultrareview from a CI job, with no interactive session?**

Yes, use the subcommand built for CI and scripts:

```bash
claude ultrareview
```

It launches the same multi-agent cloud review as the interactive `/code-review ultra` command, blocks until the remote review finishes, and prints the findings to stdout. Progress messages go to stderr, which keeps stdout parseable for whatever your script does next. The subcommand doesn't relax any prerequisites: it needs the same authentication as `/code-review ultra`, which is a claude.ai account sign-in, and the same usage-credits configuration. Ultrareview is a research preview, so the feature and its availability may change.